**The Zoom error response body**

The Zoom error response is the JSON body that the Zoom REST API returns when a call fails. It has two fields: `code`, a number, and `message`, a text description. The common-errors reference in the partner-built Zoom plugin, from Anthropic's knowledge-work-plugins repository, shows this example:

```json
{
  "code": 300,
  "message": "Request Body should be a valid JSON object."
}
```

The value of `code` is Zoom's own error code, which the reference lists separately from the HTTP status.